**`modelUsage` / `model_usage` for subagent token accounting (Claude Agent SDK)**

`modelUsage`, called `model_usage` in Python, is the Claude Agent SDK result field to use for whole-tree token accounting when an agent spawns subagents. It counts subagent requests alongside the top-level agent loop and breaks them down by model. `total_cost_usd`, the client-side cost estimate, includes subagent requests too. The result's `usage` field does not: it counts only the top-level loop, so it undercounts as soon as nesting occurs.